**If I merge Compliance API Activity Feed results from our parent key and two org-restricted keys, will deduplicating on `id` collapse a member's login into one row?**

It won't, because every copy carries its own `id`. The Activity Feed stores a sign-in, a sign-out, or certain setting changes once for the parent organization. It then adds a copy for each linked organization that the activity applies to, which is how a key restricted to one organization can read the event.

On a copy, `organization_id` names the organization that received it. A login by a member of both organizations can therefore appear three times in your merged data: the original from the parent key and one copy from each restricted key, all with different IDs.